Quarterly executive briefings are the least frequent part of the review cadence that Anthropic's Enterprise AI Transformation Guide suggests for an AI pilot. The guide says they should synthesize the pilot's findings into strategic recommendations. It also says they should include qualitative feedback, such as user testimonials and specific use cases, presented alongside the quantitative metrics.